A Model Context Protocol SDK can reach 100% protocol conformance while supporting no extensions, and extension support was likewise not required for the then-upcoming SDK conformance tiers. Its maintainers may decline a contributed extension implementation. If they do take an extension on, building it and keeping it maintained is solely their responsibility. SEP-2133, the MCP extensions proposal created 2025-01-21 and since finalized, describes this as the full autonomy of SDK maintainers.